User friendliness was Anthropic's stated reason for steering learners toward a spreadsheet edition of its prompting course. That edition is hosted on Google Sheets and relies on Claude for Sheets, an Anthropic extension. The recommendation appears in the README of the Prompt Engineering Interactive Tutorial, whose GitHub repository now carries a "No longer maintained." notice and will be archived on or after December 21, 2026.